**Pre-release checklist for user-defined tools in a Claude API integration**

Run through these items before shipping code that gives Claude its own tools.

**Schema authorship**
- Know which schemas are hand-written. Raw JSON Schema is needed for the manual tool-use approach, for SDKs without tool runner support, and for PHP's `BetaRunnableTool`, which pairs a run closure with a schema that the developer writes.

**Contents of `input_schema`** (the JSON Schema for a tool's inputs)
- Each property has its own description.
- A parameter with a fixed set of values uses `enum`, for example `"enum": ["celsius", "fahrenheit"]`.
- The `required` array holds only truly required parameters. The others are optional and have defaults.

**The `eager_input_streaming` flag**, which stops the API from buffering and validating a tool's input before streaming it
- Find every streamed request: `client.messages.stream(...)`, `stream=True`, or the Tool Runner (beta) with streaming on. The recommended default is `eager_input_streaming: true` on each user-defined tool in those requests.
- Confirm that the client can handle invalid JSON in tool input. If it has no way to do so, leave the flag off.
- Remove the flag from non-streaming requests, where the API ignores it.
- Keep it off server tools such as `web_search`, `code_execution` and `mcp_toolset`, where it is not a valid field.

| Case | Set `eager_input_streaming: true`? |
|---|---|
| Streamed request, user-defined tool, client handles invalid JSON | Yes |
| Streamed request, client cannot handle invalid JSON | No |
| Non-streaming request | No, it is ignored |
| Server tool | No, the field is invalid there |